**Q: Now that chats show up in our Cowork OpenTelemetry feed, can I treat the events as a complete log of every chat?**

Don't use them that way. In the unified Claude experience, some chats send no events, and Incognito chats are among them. For a record of chats, use the Compliance API, which requires an Enterprise plan.

For chats that do send events, the content is decided by your organization's **Content capture** checkboxes, found under **Monitoring** in **Organization settings > Data and privacy**. A chat can carry the content you selected from its first message. The `otlpContentCapture` device key doesn't apply to chats. The monitoring export itself is available on Team and Enterprise plans.